A developer has an eval that covers her Claude API workload, wants a long list of latency changes ranked against one another, and is ready to approve spending on the measurements. Those three facts together are what qualify her project for the measured search, a staged comparison of many changes on that eval. A colleague who has the eval but no approved or pending budget does not qualify, and neither does one who has a budget but no eval for the workload. Both of them should try a single change at a time instead.